Production traffic can be inspected for rewritten history without changing anything the model sees. On Claude models with preserved thinking, where replayed reasoning is checked against the conversation that produced it, a team adds one beta header and leaves `block_binding` out of `thinking`:

```http
anthropic-beta: thinking-binding-controls-2026-08-01
```

That does not switch enforcement on. Provided the request returns without an error (possible on Claude Fable 5.1, for example), the Claude API notes the outcome of the check and reports every block that failed it as a `thinking_mismatch_allowed` entry.